**My understanding is that the skill asks before launching a batch, so I can't end up with thousands of CAD files by accident. Correct?**

Correct, that approval is built into the instructions. Before generating anything, the design-space-explore skill in Claude for Manufacturing tells Claude to confirm the variant plan with the engineer and get an explicit yes. The plan covers which parameters, which ranges, which step or sampling strategy, and the resulting variant count, stated plainly. The count matters because it grows fast: five parameters at five values each give 3,125 combinations. In the skill's words, "Generating 200 variants nobody asked for is the obvious failure." More detail is in `reference/variant-generation.md`.